**A token appears in a session's history**

Reading through a past session, a developer of an event-planning app spots the agent's access token inside a tool result from a venue-search MCP server. The agent runs on self-hosted Claude Managed Agents and obtained that token through workload authorization grants, the beta feature in which the server gets an OAuth access token for each agent.

An MCP server is able to do this. It can use each token that it receives, pass the token on, or write it into a tool result, and tool results join the session history. The decision to make is about who runs the MCP server: list only MCP servers whose operator you trust. If the event-planning team can't vouch for the venue-search operator, that server shouldn't be listed for grants.